**Q: I saw something called Zilliz in the Claude plugin marketplace. Is that one of Anthropic's own plugins, and what is it for?**

No, it isn't made by Anthropic. The Zilliz plugin's listing in the Claude plugin marketplace on claude.com names Zilliz as its maker. Its purpose is managing Zilliz Cloud: the listing describes it as a "Zilliz Cloud management plugin." The plugin is organized as a set of 14 skills, and the areas they deal with include clusters, collections, vector search, backups and monitoring. The listing page, at claude.com/marketplace/plugins/zilliz, also carries a link for viewing the plugin's source.